**Porting our backend from Python to Go, and I can't work out the casing. What is `mcp_oauth_validate` called in the other SDKs?**

In Go it is `MCPOAuthValidate`, with MCP fully capitalized: `client.Beta.Vaults.Credentials.MCPOAuthValidate(...)`. This is the Claude Managed Agents (beta) method that validates an MCP OAuth credential stored in a vault, and its spelling follows each language:

| SDK | Method name |
| --- | --- |
| Python, Rust | `mcp_oauth_validate` |
| TypeScript, Java, PHP | `mcpOAuthValidate` |
| C# | `McpOAuthValidate` |
| Go | `MCPOAuthValidate` |

C# and Go are the pair that gets confused, since they differ only in `Mcp` versus `MCP`. The C# call reads `client.Beta.Vaults.Credentials.McpOAuthValidate(...)`, and the Java call uses accessor methods: `client.beta().vaults().credentials().mcpOAuthValidate(...)`.